Five reasons for rebalancing can be ticked in the memo: allocation that has drifted beyond the bands of the investment policy statement (IPS), cash to deploy or a withdrawal to fund, a tax-loss harvesting opportunity, a model change or strategy update, and a request directed by the client. A details line adds what drifted, the size of the drift and its cause, such as flows or market movement. Anthropic's Claude for Financial Advisors plugin collects these under Trigger for Action in its Rebalance Rationale Memo template.